`agents.create()` belongs to the setup stage of a Claude Managed Agents application and should not sit at the top of the hot path. Run it once, store the returned `agent_id`, and reuse that ID for every later session. Configuration changes go through a different call:

```
POST /v1/agents/{id}
```

An update that changes the agent creates a new version. Sessions can pin to a specific version, which is what makes a run reproducible after the agent has been edited.